`client.Files.Upload` sends a file to the Claude Files API from the Anthropic C# SDK (12.41.0 or later, no beta header). It takes a `FileUploadParams` whose `File` property is a `BinaryContent`, and awaiting it yields a `FileMetadata`. The file's identifier is in the `ID` property of that result.

```csharp
FileMetadata meta = await client.Files.Upload(new FileUploadParams
{
    File = new BinaryContent
    {
        Stream = File.OpenRead("doc.pdf"),
        FileName = "doc.pdf",
        ContentType = new("application/pdf"),
    },
});
Console.WriteLine(meta.ID);
```